To give one MCP server in Claude Code its own tool-execution limit while other servers follow `MCP_TOOL_TIMEOUT`, the value has to be attached to that server. Consider a value of 500: placed in `MCP_TOOL_TIMEOUT`, it is raised to one second, but placed on an individual server it has no effect, since numbers under 1000 are ignored there. The server-level override is the `timeout` field in `.mcp.json`.